**No budget for container infrastructure. Am I stuck with worse answers on detailed images?**

*Solo developer here, with a side project that sends crowded charts to Claude Fable 5.1. I read that it's containers or nothing.*

There is a middle option. If a container is too much overhead, give Claude Fable 5.1 just an image-cropping tool, one that returns a chosen region of the picture cropped and enlarged. That alone helps, since the model can inspect specific details more deeply. The full benefit still belongs to the heavier setup: the model running as an agent with a container that holds the raw images or videos and libraries such as PIL and OpenCV. A working crop tool definition is at https://platform.claude.com/cookbook/multimodal-crop-tool.